When you hand out a key so that a job can pull your organization's Activity Feed from the Compliance API, you are granting more than the feed. The same key, whether it belongs to your organization or to its parent organization, also reads every part of your Access Transparency transparency log (beta), down to the event fields that entry bundles carry as leaf bytes. Anthropic defines no separate transparency log permission that could be given or withheld on its own.